On a help desk ticket, a front-end developer reports that her Claude Code plugin can no longer set even an ordinary environment variable it set yesterday. The technician, Ravi, finds that the organization's policy on her machine cannot be read.

That explains it. Claude Code's built-in sec-default mod pins certain variables at the `env.set` event, refusing a personally installed (`user`-tier) plugin that sets or unsets them. It reads policy through `$.settings.read({ source: "policy" })` and fails closed, so an unreadable policy counts as a policy in force. With no policy to read, every variable counts as pinned, not just the usual ones.

Ravi also wonders whether `allowModsToOverrideDenyRules` would give her plugin access to pinned variables. It would not: that option does not unpin variables.